Newly hired onto a retailer's legal team, Samira is configuring a privacy tool and wants to know which internal names and reporting lines she should look up first.

When a user picks "In-house" as the practice setting, the `cold-start-interview` skill of the privacy-legal plugin, from Anthropic's claude-for-legal GitHub repository, tells Claude to ask for the full escalation matrix, meaning who an issue goes to and when. It covers four things: who the GC/CLO (general counsel or chief legal officer) is, the reporting line of the DPO (data protection officer), when to loop in Security for a breach, and when something goes to the business.

Every skill in the plugin uses this matrix. Samira need not type it from memory, since the skill tells Claude to prompt for a link or a paste first when information like an escalation matrix is probably already written down.